**I figured every tool call in Claude Code was its own turn, so my Stop hook should fire after each one. Why doesn't it?**

Because a turn is larger than a tool call. In Claude Code, a turn is one complete response from Claude: it starts when you send a message and is over once Claude has finished responding. Any number of tool calls can happen between those two points, and Stop hooks fire at the end of each turn. A session is made up of many turns, and the agentic loop of gathering context, acting, and verifying describes the activity inside a single one.